When you name the IAM role that runs Terraform, or any role of yours that needs a customer-held Enterprise Frontier Safeguards (EFS) bucket on Amazon S3, keep `anthropic-efs-` out of both its name and its path. The bucket policy denies all S3 actions to roles named `anthropic-efs-*`. The only exception is a role in the bucket's own AWS account, with no path, matching `anthropic-efs-<role_digest>-*`, where the digest is the setup's 20-character identifier for that bucket. That rule is `OnlyThisStacksAnthropicRoles`. Putting an `anthropic-efs-*` role under a path gets it denied by `NoAnthropicRoleUnderAPath`.